Guests at a ski resort ask a chat assistant about lift status, snow depth and lesson slots, often in one sentence. The developer has budgeted a week for code that collects Claude's tool requests and packages the answers.

Most of that week can be saved. For most applications that give Claude tools, the recommended choice is the Tool Runner in the Claude API SDKs. It handles responses that contain multiple tool calls and formats the tool results, so the developer doesn't write that handling.

A hand-written loop is the right choice when the app needs direct control over how the calls run, such as custom batching, custom ordering or custom error handling. If the resort later wants its own fallback whenever the lift sensor feed fails, that is custom error handling and a reason to switch to the manual pattern.